**Did the training workshop double tool use?**

A real-estate group ran Cowork workshops in early November 2026, and its analyst is building a before-and-after slide. Calls from Cowork to connected apps appear to soar right afterward. Many of the group's sessions run in the cloud, in Anthropic-managed environments instead of on the user's machine.

The slide would credit the wrong cause. In Claude Enterprise Analytics API user activity, `connectors_used_count` counts successful connector calls made in those cloud sessions, but for dates before November 9, 2026 it leaves out most of them. This holds in both `cowork_metrics` and `chat_cowork_unified_metrics.sessions`.

Earlier dates are not restated, so the counts rise on November 9 with no change in use. Totals from either side of that date should not be compared. The most recent available day can also be low until the next day's data arrives.